The recommended replacements for Claude Opus 4.5 and Claude Sonnet 4.5 don't accept a prefill, which is an `assistant` message placed last in a Messages API request's `messages`. On Anthropic-operated platforms, Claude Opus 4.5 is deprecated and Claude Sonnet 4.5 is retired. Changing only the model ID during a migration therefore isn't enough for code that prefills. The request has to end with a `user` message and use an alternative, such as structured outputs for JSON that follows a schema, or a format description in the system prompt.